The header `anthropic-beta: telemetry-destinations-2026-08-11` is the beta header of the Claude API's telemetry destinations API, which manages the OTLP endpoints that receive OpenTelemetry spans from the Claude API. Requests that still send it keep working, and so do requests from the SDK and CLI versions released during the beta. Responses to these requests keep the beta's field names. Migrating off the beta takes two changes: remove the header, and switch to the new field names, such as `delivery_health.traces.last_error` in place of `delivery_health.last_error`.